HubSpot Skills - Automations.app is a plugin listed in the Claude marketplace. It provides Agent Skills, meaning packaged skills that are added to Claude, for work with HubSpot. The listing describes nine areas of coverage: HubSpot CRM, lifecycle stages, audience segmentation, marketing email, campaigns, workflows, sales pipelines, Service Hub tickets, and revenue reporting. Its marketplace page on claude.com carries an "Add to Claude" link and shows included skills such as hubspot-crm-data-quality and hubspot-email-performance.